**Compatibility table: which Claude model IDs accept the `compact_20260112` edit**

Threshold compaction lets the Messages API summarize older context automatically when input tokens reach a threshold. Before enabling it, check the model ID in the request against this table.

| Family | Supported model IDs |
| --- | --- |
| Fable | `claude-fable-5-2`, `claude-fable-5-1`, `claude-fable-5` |
| Mythos | `claude-mythos-5-2`, `claude-mythos-5-1`, `claude-mythos-5`, `claude-mythos-preview` |
| Opus | `claude-opus-5-6`, `claude-opus-5-5`, `claude-opus-5`, `claude-opus-4-8`, `claude-opus-4-7`, `claude-opus-4-6` |
| Sonnet | `claude-sonnet-5-6`, `claude-sonnet-5-5`, `claude-sonnet-5`, `claude-sonnet-4-6` |
| Haiku | `claude-haiku-5-5`, `claude-haiku-4-5-20251001` |

That makes nineteen models. The Opus entries reach back to version 4.6, as do the Sonnet entries, and the older Haiku model is listed by its dated ID.

The feature is in beta wherever it is offered, with no exceptions among these seven platforms:

- Claude API
- Claude Platform on AWS
- Amazon Bedrock
- Amazon Bedrock (bedrock-runtime)
- Claude Models on Google Cloud (Anthropic managed)
- Claude Models on Google Cloud (Google managed)
- Microsoft Foundry

Choosing a supported model does not switch compaction on. A Messages API request opts in with two identifiers that share a date but not a format. The first is the beta header `compact-2026-01-12`, which is hyphenated. The second is an edit in the request body, written with an underscore and an eight-digit date:

```json
{"context_management": {"edits": [{"type": "compact_20260112"}]}}
```